**How supplied hooks stay separate from yours**

Your seeded `settings.json` and your scripts at `hooks/<name>` aren't modified when Anthropic's control plane supplies hooks to a Claude Code self-hosted session, which works on v2.1.229 or later. Registration happens in a separate settings file handed over with `--settings`, and the scripts go into a reserved location in the session's config directory that is rebuilt per session. That location is `hooks/.ccr-launcher/`, and anything you place at `~/.claude/hooks/.ccr-launcher/` on the host never gets seeded into sessions. Self-hosted environments are in public beta for Team and Enterprise plans.